On a weekend visit to her son's college town, Priya has narrowed lunch down to two cafés. She still wants to see what dishes each one serves and whether either closes early on Sunday.

When a search result doesn't settle a choice, the Yelp plugin for Claude lets the user open a business's page on Yelp. The plugin's listing in the Claude marketplace says these business pages offer more detailed business information, reviews, hours, menus and photos. Priya can open each café's page on Yelp, look for the menu to compare dishes, and look at the hours for Sunday. The pages add detail to the plugin's search results, which are themselves powered by Yelp.